**Carousel screenshots for an MCP App listing**

Carousel screenshots are the images an MCP App, a remote MCP server that surfaces interactive UI, submits for its Claude Connectors Directory listing. The specification is 3–5 PNG images, at least 1000px wide, in any aspect ratio. Each is cropped to the app response only, without the prompt in the image, and the prompt text is provided separately for each screenshot. Video and GIF aren't accepted. One batch covers all surfaces, so no separate mobile assets are required.